Dana runs a one-lawyer office and gave up on a legal tool that kept asking about board reporting. She wants to know whether the litigation-legal plugin in Anthropic's claude-for-legal repository will do the same. Its `/cold-start-interview` skill branches by role. With the role `solo`, she runs the Solo path and then also the Firm-associate path that follows it; users with the role `in-house` or `firm-associate` skip the Solo path. The skill frames solo practice around caseload, client expectations, retainer or contingency economics and office management. It says the in-house world of ASC 450 reserves, board memos, outside-counsel oversight and settlement-authority ladders up to a GC does not apply to her. It invites seed documents such as a prior demand letter, a retainer agreement or a client-update email.